**Photos reach Claude straight from another team's service. Can I fix the coordinates on my side afterward?**

*They won't add a resize step for us, and the boxes don't line up with the files.*

You can, provided you know each uploaded image's width and height in pixels. Claude's coordinates are pixel positions in the image after the Claude API has resized it to the model's limits, so the correction has two parts. First compute that resized size from the upload dimensions and the called model's resolution tier: a 1568 px edge and 1568 tokens for standard, 2576 px and 4784 tokens for high-resolution. Then divide the returned pixels by that size to get normalized values, and multiply by the original's dimensions if you want positions on the file. PDF uploads are excluded, because you don't know their pixel dimensions.